Dmitri supports three teams that each run Claude Code through a different cloud. Their tickets quote different errors, and he has been treating them as unrelated bugs.

All three usually have one cause: the cloud provider's command-line tool is likely not signed in within the shell that runs Claude Code. The wording tells him which provider is involved:

| Message | Provider |
| :- | :- |
| `Could not load credentials from any providers` | Amazon Bedrock |
| `Could not load the default credentials` | Google Cloud's Agent Platform |
| `ChainedTokenCredential authentication failed` | Microsoft Foundry |

This applies when Claude Code has been configured to use a cloud provider. Dmitri now asks each person to check authentication in that same shell: `aws sts get-caller-identity` for Bedrock, `gcloud auth application-default login` for Agent Platform, or `az login` for Foundry.